A university IT administrator removed the hands-off mode from every lab machine, assuming that Claude Desktop would then stop asking the model provider to check Claude's actions. The gateway logs still showed such requests the next morning.

The setting he changed was **Allow Auto mode** (`autoModeEnabled`). Turning it off removes Auto mode from both tabs once each user quits and reopens Claude Desktop, but it doesn't end the review requests. In Claude Desktop 19.28495.1 or later on an LLM gateway, a session in the Claude tab in **Manual** mode asks the provider for the review even where `autoModeEnabled` is `false`.

The setting that stops those requests is a different one, **Server-side Auto mode checks** (`inferenceGatewayAutoModeServerChecks`). With it off, shell commands in **Manual** mode run with no review and, by default, with no approval prompt.